An agent that subscribes to GitHub push events through an MCP (Model Context Protocol) server cannot use the Events extension to ask for pushes that happened before it subscribed. Nor is guaranteed delivery part of what the extension covers in this revision. The first limit follows from how SEP-3415, the Events extension (created 2026-10-05), defines its cursor, the opaque marker a client uses to resume: it points at "now" and onward, with no reach back before subscription time.